Matching zsh's undo shortcut and leaving existing Ctrl+U behavior intact were the points behind making Ctrl+_ the prompt input undo key in Claude Code 1.0.45. Undo had landed on Ctrl+U only one version before, in 1.0.44, when Ctrl+Z was reassigned to suspend Claude Code (running `fg` resumes it). The feature's original bindings, from Claude Code 1.0.33, were Ctrl+Z and the vim `u` command.